**`loop.md` in Claude Code**

`loop.md` is a plain Markdown file whose instructions replace the built-in maintenance prompt that `/loop` runs when given no prompt. It defines one default prompt for bare `/loop` and is not a list of separate scheduled tasks. Claude Code ignores the file whenever a prompt is supplied on the command line. This `.claude/loop.md` keeps a release branch healthy:

```markdown
Check the `release/next` PR. If CI is red, pull the failing job log,
diagnose, and push a minimal fix. If new review comments have arrived,
address each one and resolve the thread. If everything is green and
quiet, say so in one line.
```